**Q: Quick check: the `write` tool config on `anthropic_beta_bedrock_agent` is just an on/off switch plus a permission policy?**

That's right. In the Anthropic Terraform provider, the `tools.agent_toolset_20260401.configs.write` block of this resource, a Managed Agents agent on Amazon Bedrock, has only two attributes, and both are optional. The Boolean `enabled` sets whether the tool is enabled and available to Claude, overriding the `default_config` setting. The `permission_policy` attribute controls whether tool calls are auto-approved or require confirmation.

```terraform
write = {
  enabled           = true
  permission_policy = { always_ask = {} }
}
```

By comparison, the `web_search` block has those same two attributes plus `allowed_domains`, `blocked_domains` and `user_location`.